**Q: I keep tweaking prompts and guessing whether they got better. Does Anthropic's Vertex AI course show how to measure that?**

It does, in the "Prompt evaluation" module of the Claude Academy course "Claude with Google Cloud's Vertex AI". An eval, short for evaluation, is a test of how well a prompt performs. After an introductory lesson, the module walks through a typical eval workflow, generating test datasets and running the eval. Two lessons on scoring follow: model based grading and code based grading. The module finishes with the quiz on prompt evaluation, which is listed at 3 minutes and is quiz 2 of the course's 9.